The `cmek_preserve` event in Claude Platform's Access Transparency marks a change in the retention state of an organization's content: Anthropic has preserved it beyond the standard retention window. Who started the preservation does not affect whether the event is written to the Compliance API Activity Feed. Ordinarily preservation follows a human review of the content, but an automated safety pipeline can also initiate it, and both paths produce the event.